`meeting_service_components/meeting_audio_interface.h` is one of the required headers in the Zoom plugin's Windows Meeting SDK Custom UI example (anthropics/knowledge-work-plugins), and its position in the include list is constrained. It must come ahead of `meeting_service_components/meeting_participants_ctrl_interface.h`. The example marks the rule with a comment on the audio include line.

```cpp
#include <meeting_service_components/meeting_audio_interface.h>          // Before participants!
#include <meeting_service_components/meeting_participants_ctrl_interface.h>
```